Switching Claude models doesn't cost you server-side traces, because every model is covered. The same holds across the Messages API and Managed Agents, and across Claude Models on Google Cloud (Anthropic managed), Claude Platform on AWS, and the Claude API itself. The feature providing these spans is OpenTelemetry API tracing, which you turn on by adding a destination that names your OTLP endpoint.